Two teachers building a tutoring tool have each written a prompt for explaining fractions, and they cannot agree on which is clearer. They want the pair compared on that one quality, with a winner named.

In the Vouch plugin, vouch-judge compares two candidates under a named judging criterion and returns a winner verdict. The comparison is between exactly two candidates, and the criterion is named, so the verdict speaks to the quality being judged. Here the two prompts are the candidates and clarity would be the criterion.

Prompts are only one kind of candidate. vouch-judge can also compare SKILL.md files, subagent definitions, settings/MCP configs, hooks or pipeline.md files, so the teachers could use it again if they later disagree over two versions of a subagent definition.